**Why header and test controls are missing on the first endpoint screen**

Someone connecting an AI security server to Claude Enterprise Inference hooks sees just one field at the start: the `https://` address that receives verdict requests. Headers and testing appear later in the sequence. After clicking **Configure** and filling in **Endpoint URL** in **Set up endpoint**, click **Next** to save, copy the signing secret somewhere secure, and click **Next** once more. The dialog box returns with **Custom request headers** and **Test connection**; headers typed there are kept by clicking **Save**. From the first save onward, the page's button is labeled **Edit**.